**When are Claude Code checkpoints actually worth using? I've never touched them.**

A checkpoint in Claude Code is a restore point for the files Claude edits, and every prompt that starts a turn creates one automatically. Run `/rewind` in your session to go back to one.

Three situations suit them especially well. When you are exploring alternatives, you can let Claude try different implementation approaches without losing your starting point. When you are recovering from a mistake, you can quickly undo a change that introduced a bug or broke functionality. When you are iterating on a feature, you can experiment with variations knowing that you can revert to a working state. Checkpoints are meant for quick recovery within a session, so keep Git for permanent history.